**What you can do mid-session without a cache rebuild**

Prompt caching in Claude Code reuses the unchanged start of each request, so anything that only adds to the end of the conversation, or never touches the request, leaves the cache usable. That covers spawning a subagent, rewinding, running `/recap`, changing output style, and moving between Manual and accept edits modes. Edits to repository files and to CLAUDE.md during a session qualify too. Invoking a skill or command also belongs here, unless its `model` value applies and makes the turn a model switch.